**If I remove a project through the Compliance API, only the project and its files go away, correct? Chats shouldn't notice.**

That assumption is unsafe. On December 11, 2026, Anthropic's Compliance API gained the ability to delete projects in the new projects experience and their files. Deleting such a project also deletes its remote sessions, and that can affect chats that continue in those sessions.

The order of operations matters for this reason. Work out what you must keep, export it, and only then delete the project. When you decide what to export, account for the remote sessions and the chats that continue in them, as well as the project's files.